At a veterinary-supplies distributor, one person handles AWS and another administers Claude. The AWS engineer sends a message that says, "Key's ready, it's called anthropic-cmek," and the Claude admin can't tell whether that is enough to set up the order-help assistant's workspace.

It isn't. Adding a customer-managed encryption key (CMEK) on Claude Platform on AWS requires the ARN of the key itself. The engineer can find it in either place:

- the AWS KMS console, by opening the key under **Customer managed keys**
- the `KeyMetadata.Arn` field in the output of `aws kms create-key`

`anthropic-cmek` is an alias, which is fine as a label inside AWS KMS. Anthropic rejects alias ARNs, though, so the alias's ARN won't work as a substitute. The engineer should also confirm that the key is single-Region, because multi-Region keys are rejected too.